A postdoc inherits RNA sequencing data from a departed colleague whose notes don't say clearly how the libraries were prepared. The last column of his sample list asks about strand direction, and he is unsure what to enter.

In an nf-core/rnaseq 3.22.2 samplesheet (the CSV that lists the samples), the required `strandedness` column accepts four values: `auto`, `forward`, `reverse` or `unstranded`. The reference page in the nextflow-development skill of Anthropic's Bio-Research plugin recommends `auto`, in which strandedness is inferred from the data. That fits the postdoc's case, since he does not need to know the protocol.

For users who know their protocol, the reference maps the other values. It assigns `forward` to TruSeq Stranded and dUTP protocols, `reverse` to ligation-based protocols, and `unstranded` to non-stranded protocols. His row would look like this:

```csv
TREATMENT_REP1,/path/to/treat1_R1.fq.gz,/path/to/treat1_R2.fq.gz,auto
```